**Worked example: the final pass of a Binder Gauntlet campaign**

Suppose a team is following Binder Gauntlet, the de novo miniprotein binder design guide in Anthropic's `anthropics/life-sciences` repository. It has ESMFold2, Boltz-2 and Protenix installed, all structure predictors that the guide's step catalogue lists. The team screened its candidates with ESMFold2 and Boltz-2, left Protenix untouched, and has now narrowed a few hundred candidates to about thirty. Step 6, the final GPU pass, goes as follows.

1. **Gather the input.** All of the selected designs go into one FASTA file.
2. **Pick the held-out predictor.** The catalogue requires the predictor that played no part in steps 3–5 (re-prediction, scoring and the in-loop checks). Here that is Protenix.
3. **Raise the seed count.** The final pass uses more seeds than the screen did. The catalogue gives no fixed number.
4. **Run it once.** All thirty designs go through in a single run that writes to `predictions/final/`. The exact command comes from the team's own `TOOLS.md`, the file that records how each tool is called on their machine.
5. **Score again.** Step 4, the CPU step for scoring, pose agreement and clustering, is repeated over `predictions/final/`.
6. **Report both sets.** The Protenix numbers are placed in the report beside the screening numbers from ESMFold2 and Boltz-2, and the disagreement between them is stated, as section 9 of the guide asks.

For planning, the catalogue puts this run at typically well under an hour for a set of this size. That figure is an order of magnitude for a first run on one data-centre GPU with 40 GB of memory or more, and it shifts with the tool, the build, the GPU and the lengths. The catalogue tells users to time their own first small batch and plan from that.